**Q: Why does `mcp-inspector --cli ... --method logging/tail` get rejected? I figured any Inspector method would work from the command line.**

The rejection is deliberate. The MCP Inspector CLI refuses methods that are stream-only or session-only, and `logging/tail` and `events/stream` are two examples. A CLI run connects to the Model Context Protocol server, invokes one request, prints the result and exits, and a process that exits can't hold a stream open.

For events, the CLI has a one-shot method, `events/poll`, which polls one event type once and requires `--event-name`. For a flow that spans one session, such as tasks, subscriptions or elicitation, use the mcpdo connection client, which keeps its connection open between commands.